**Three seconds is the floor for RTMS keep-alive pings**

Three seconds is the shortest keep-alive interval for a Zoom RTMS (Real-Time Media Streams) bot per Zoom's docs, as cited by the RTMS bot example in the partner-built Zoom plugin for Claude, which suggests staying between 3s and 30s. For retries it suggests 3 to 10 initial connection attempts spaced 2s to 15s apart, and 2 to 5 reconnect attempts with a base delay of 1s to 5s. The ping setting is `keepalive_interval_ms` (default 5000), and the config loader enforces the floor:

```javascript
keepalive_interval_ms:
    Math.max(parseInt(process.env.RTMS_KEEPALIVE_INTERVAL_MS) || 5000, 3000),
```